It is late afternoon, and an insurance agent has phoned three policyholders and mailed one renewal form. He wants those items off his GoHighLevel list, and he also ticked one off by mistake yesterday.

The complete-tasks skill in the Task Manager for GoHighLevel plugin for Claude covers both needs. It marks GoHighLevel tasks as done or opens them again, one or several at a time. Before anything changes, it shows exactly which tasks are affected, and it acts only after approval. Its description says to use it when someone says done or finished, says they called or sent it, or asks to tick off or close a task. He can report his calls, check the list shown, and approve it.